Twenty skill folders and 16 metadata pairs are the limits for a Claude Managed Agents agent defined on Amazon Bedrock with the Anthropic Terraform provider. A metadata key can run to 64 characters and its value to 512. The folders go in `skills` and the pairs in `metadata`, next to an optional system prompt (`system`) and an optional account of the agent's job (`description`), all on the `anthropic_beta_bedrock_agent` resource.

```terraform
skills   = [{ sandbox_path = { path = "/workspace/skills" } }]
metadata = { foo = "bar" }
```